**The "connectors couldn't load" banner on Claude Enterprise**

An Enterprise member may see a banner saying connectors couldn't load and offering a retry. An administrator doesn't need to worry that this gap lets a blocked tool through to Slack, Google Drive, or another connected service, since Claude denies access rather than granting it in this state. The banner appears when connector permissions, which custom roles define, are unavailable for a short time.